Feature removal is an option in the Model Context Protocol (MCP) release cycle when a defect cannot be fixed safely before the specification release. The affected feature and the changes that depend on it can be removed from the release. Removal follows the same procedure and vote as a critical fix after hard freeze: a pull request coordinated by the primary release manager and a recorded vote of eligible Core Maintainers. The rest of the specification is released on schedule.